The jurisdiction delta check in the vendor-agreement-review skill of Anthropic's claude-for-legal repository has one item on indemnification and one on confidentiality term. The first notes that some states void indemnification for the indemnitee's own negligence. The second notes that some jurisdictions limit "perpetual" confidentiality to a reasonable period. Each is tagged `[jurisdiction — verify]`, and Claude is told to check the contract's actual governing law against them before accepting playbook positions.